Code that already consumes a Claude Managed Agents (beta) session stream can learn how much the session has consumed without making separate fetch requests. The platform emits the cumulative totals as an event, which is also kept in the session's event history for later reading. It holds the `usage` object, and `budget` is included only for sessions that have a budget. That event's type is `session.usage`.